**I assumed Perspective AI was just another survey tool with an AI label on it. Is that fair?**

That description misses how Perspective AI says it works. According to its Claude marketplace listing, Perspective AI runs customer research as AI-moderated conversations rather than surveys. The listing characterizes a survey as collecting whatever the question happened to ask. In Perspective AI's approach, an AI interviewer holds a real conversation with each person and follows up when an answer is vague. You get back two things: the quotes from participants and the structured data behind those quotes.